**Splitting a tool's return value into data and directions**

Imagine a library catalog tool whose output reads "3 copies available. Offer to reserve one." The first sentence is data and the second is the developer's instruction. Claude is trained to treat instructions inside tool results as potentially untrusted third-party content, so on the Claude API it may refuse or ask the user to confirm. Separating the two resolves this. "Offer to reserve one" moves to a following `user` turn, or to a mid-conversation system message on supported models, and "3 copies available" is all that remains in the `tool_result`.